**Q: Writing style rules for our Claude API chat backend. What's the simplest rule for handling conversation history safely?**

Keep `system` and `tools` unchanged for the whole session, and only append to `messages`. That rule covers two risks. The first is the prompt cache, which bills an already-seen request prefix at the model's cache-read rate and restarts when that prefix is edited. The second applies on models that run the preserved-thinking check: each thinking block is tied to the conversation that produced it, so an edit to `system`, `tools` or an earlier message breaks the model's earlier reasoning too. The edits that invalidate thinking blocks are the same edits that restart the cache, which is why your style guide needs one rule here instead of two.